**Q: When should I turn to the DBA agent in the CockroachDB plugin for Claude Code, and what do I say to it?**

The CockroachDB plugin's marketplace listing recommends the DBA (database administrator) agent for autonomous deep-dive diagnostics. It offers two example prompts: "Diagnose why this query is slow" and "Check my cluster health and recommend improvements". The first targets a single query, and the second asks about the cluster as a whole. The listing describes the agent as having deep knowledge of CockroachDB distributed SQL internals, for diagnosing performance issues, reviewing schema designs, analyzing query plans and planning multi-region deployments.